`MessageParam.new(**hash)` is the way to turn a hash into a typed message through the union in v2 of the Claude API Ruby SDK (API version `2026-10-21`). The double splat is needed because the constructor accepts keywords only.

```ruby
Anthropic::MessageParam.new(**hash)
```

The hash has to carry a valid role. When `role:` is absent, or is something other than user, assistant, or system, the call raises an `ArgumentError`.